**What should my loop do if the response asks for a tool I never defined?**

Send back an error result for that call. In a manual Messages API tool loop, dispatch each call explicitly by `block.name`, routing every name you support to its handler. An unknown name gets a `tool_result` with `is_error` set to `True`, so a model that hallucinates a tool can recover. The Claude Cookbook's Python loop has one tool, `zoom`, which crops and magnifies an image region:

```python
for block in tool_calls:
    if block.name != "zoom":
        tool_results.append(
            {
                "type": "tool_result",
                "tool_use_id": block.id,
                "content": f"Unknown tool: {block.name}",
                "is_error": True,
            }
        )
        continue
```

`tool_calls` holds the response's `tool_use` blocks, and `tool_results` goes back in the next user message. As you add tools, route their names at this point.